**Annotated results summary: a spam-moderation classifier**

Below is an illustrative summary of an eval for a comment classifier built on the Claude API, followed by notes on why each line is present.

```
Cases: 500 (450 not spam, 50 spam)
Majority-class baseline accuracy: 90%
Current prompt: accuracy 96%, precision 80%, recall 80%, specificity 97.8%
Known divergences from production:
  - eval comments are shorter than those sampled from live traffic
  - eval is single-turn; production also classifies within long threads
Expected effect of hillclimbing: mainly cost or latency
```

**Case counts and baseline.** The label distribution is checked first. Here nine in ten cases are not spam, so always answering "not spam" gets 90%. That figure, the majority-class baseline, belongs beside the model's score, where it puts the 96% in context.

**Metrics.** Both positives and negatives exist in this set, so precision (flagged comments that are spam), recall (spam that is caught) and specificity (clean comments left alone) are preferred to accuracy alone.

**First divergence.** It was found by comparing a handful of eval cases with production traffic. Stating it at the top lets readers calibrate how far the results carry over.

**Second divergence.** This one concerns interaction shape. A single-turn eval cannot capture effects that arise only in long multi-turn or agentic settings, and an eval of the long kind likewise misses effects of the short kind. An obvious mismatch is named up front.

**Last line.** A hillclimb is an iterative effort to improve a prompt or configuration against the eval. With the baseline prompt at roughly 95% or above, such an effort mostly moves cost or latency. The work is useful, and the team is told this before it begins.